**Getting a fresh passkey after clicking Forget**

For the next pairing to show a fresh passkey, a Hardware Buddy device has to erase the Bluetooth LE bonds it has stored. The Claude desktop app asks for this when the user clicks **Forget**. The firmware should wipe its bonds and acknowledge the request the same way it acknowledges other commands, with `{"ack":"unpair","ok":true}`. The message that the desktop sends for this purpose in the Hardware Buddy BLE protocol is:

```json
{"cmd":"unpair"}
```